**Session tool runner options**

`tool_runner()`, reached as `client.beta.sessions.events.tool_runner()` in Python, `client.beta.sessions.events.toolRunner()` in TypeScript and `client.Beta.Sessions.Events.NewToolRunner()` in Go, runs tool calls for a single Claude Managed Agents (beta) session on self-hosted infrastructure. It accepts a tool list as `tools` (Go: `Tools`). It also accepts `max_concurrent_calls` (TypeScript: `maxConcurrentCalls`; Go: `MaxConcurrentCalls`), the same option `EnvironmentWorker` has for how many of a session's tool calls run at once. Building the list is your job: set up an `AgentToolContext`, then pass it to `beta_agent_toolset_20260401(env)` or the TypeScript or Go equivalent.